`ns_getSubsidiaries` is the NetSuite call that Anthropic's Small Business plugin lists for reading a business's locale from its ledger. According to the plugin's currency and locale rule, the subsidiary record carries the country and the base currency. The financial year end is different: it comes from NetSuite's accounting-period setup, so a skill should ask the owner for it if the connector does not expose it.